**Don't I have to test every Claude model at every effort level before naming the cheapest setup?**

A full grid isn't required. In an eval-driven cost-reduction search, you move through model/effort pairings (cells) in what is called the model×effort walk, and the walk stops itself. It ends when two conditions hold together:

1. No unprobed cell projects under the cost of the incumbent, your current best configuration.
2. The extension trigger, the condition for extending the walk further, is quiet.

At that point the incumbent is the answer, even with cells left untested. Verify cache health after every step, since Claude's prompt cache is per-model and a silent invalidation corrupts the cost measurements the walk depends on.